A procurement analyst has been asked to write a two-line summary of what a security vendor promises from its Claude integration. He needs to separate the vendor's own claims from neutral description.

For Pi Security, a plugin in the Claude marketplace described there as an agentic product security platform, the promise fits in one sentence of its listing: "Integrate Pi Security with Claude to give your workflows superpowers and unlock new ones using our industry-leading context engine." The sentence makes two claims. The integration strengthens workflows that a team already has, and it opens up new ones. Both are credited to Pi Security's context engine. The word "our" shows that the vendor is speaking, so the analyst should attribute "industry-leading" to Pi Security's listing and keep it in quotation marks.